**How to fetch one Claude Tag Bundle with curl**

In the Claude API's beta organization API, the Get Bundle endpoint returns a single Claude Tag Bundle, which is a named set of access that Claude can use in a Slack channel or workspace. These steps retrieve one from a shell.

1. Put the Bundle's identifier in `BUNDLE_ID`. It fills the `bundle_id` path parameter, a string that begins with `capp_`.
2. Put your API key in `ANTHROPIC_API_KEY`. The request sends it as a Bearer token in the `Authorization` header.
3. Send a GET request to `/v1/organizations/claude_tag/bundles/{bundle_id}`:

```bash
curl https://api.anthropic.com/v1/organizations/claude_tag/bundles/$BUNDLE_ID \
    -H 'anthropic-version: 2026-10-21' \
    -H 'anthropic-beta: experimental-claude-tag-2026-10-21' \
    -H "Authorization: Bearer $ANTHROPIC_API_KEY"
```

The command sets both of the endpoint's optional headers. `anthropic-version` takes a string, here `2026-10-21`. `anthropic-beta` takes an array of AnthropicBeta values, and this request sends one of them, `experimental-claude-tag-2026-10-21`.

4. Read the body. On HTTP 200 you receive a `BetaClaudeTagBundle` object. The example response for this endpoint has seven fields: `id`, `created_at`, `description`, `display_name`, `instructions`, `type`, and `updated_at`. Its `type` is `"bundle"`, and its `created_at` and `updated_at` values are written like `"2019-12-27T18:11:19.117Z"`.